**The `slack` object in a Get Slack Channel response**

`slack` is a top-level object in the example response of the Claude API's beta Get Slack Channel endpoint for Claude Tag. It holds two fields, `channel_id` and `workspace_id`:

```json
"slack": {
  "channel_id": "C0456EFGH",
  "workspace_id": "T0123ABCD"
}
```

These fields are separate from the response's top-level `id`. The endpoint's path, `/v1/organizations/claude_tag/slack_channels/{id}`, takes the channel identifier that starts with `slch_`.